It is a developer's first week at a software company, and the repository he has inherited is large and complicated. He cannot tell how the parts fit together or which components rely on which.

One answer comes from Anthropic's guide on scaling agentic coding, which lists accelerated onboarding among the uses of agentic coding tools. These are AI systems that act as autonomous coding agents and are capable of understanding context. The guide says new engineers can explore and understand complex codebases by simply asking questions about architecture, dependencies, and implementation details.

In practice, the developer puts his questions to the tool. He might ask how the system is structured, which is a question of architecture. He might ask what a given module depends on, or how a particular feature is implemented. According to the guide, this kind of questioning is how such tools speed up onboarding.